Before you can access Claude models on Vertex AI, you need to authenticate with Google Cloud Platform (GCP). The Claude Cookbook guide "Retrieval augmented generation" (July 2, 2024) included a question on this step in its end-to-end evaluation, and the expected answer was a single `gcloud` command that is run first, ahead of any access to the models:

```
gcloud auth application-default login
```